"Cost optimization on the Claude API" is an Anthropic cookbook located at `https://platform.claude.com/cookbook/cost-optimization-cost-optimization`. It is a runnable, end-to-end worked example of the cost-optimization workflow, the process for cutting Claude API spend per completed task. During a `/claude-api cost-optimize` pass it is fetched when the user needs the full write-up, and it is one of the published sources behind the workflow's measured results.